**Q: I thought `CLAUDE_CODE_SIMPLE` gave Claude Code only Bash and left everything else alone. Now it edits files, but my hooks and CLAUDE.md are ignored. What happened?**

Simple mode changed in two consecutive releases. In Claude Code 2.1.49 (February 19, 2026), it gained the file edit tool in addition to the Bash tool, which allowed direct file editing.

Then version 2.1.50 (February 20, 2026) made `CLAUDE_CODE_SIMPLE` mode also disable four things for a fully minimal experience:

- MCP tools
- attachments
- hooks
- CLAUDE.md file loading

Both things you noticed are therefore intended. If your workflow depends on hooks, on MCP tools or on instructions kept in CLAUDE.md, simple mode is the wrong fit, since 2.1.50 turned those off in that mode.